# Decision Guide: Closing an /alts-brief Chat Reply

After writing its brief on a client's alternative investments, the /alts-brief skill in Anthropic's Claude for Financial Advisors plugin has Claude reply in chat. The reply begins with the brief's own Executive Summary sentences, leaves the position table and flags in the file, and ends with a single short set of items: directions to go deeper, the format question, and the "For the advisor" questions. What goes into that set depends on the run.

**Did any platform return positions?**
- If yes, offer two to four directions, limited to what the run can deliver. A fund-level look is offered only for positions a platform actually returned.
- If no, keep the close shorter and do not pad it. The manual fallback, which is to upload a statement or export or to paste position details, takes the place of the directions.

**Which questions belong under "For the advisor"?** Every question the brief was written around, including these where they apply:
- the lookback window, if it defaulted to trailing 12 months;
- whether the firm counts unfunded commitment toward the alts target;
- the advisor's cash-buffer threshold, if Claude assumed one;
- whether two positions that couldn't be matched are the same fund;
- whether the household holds anything on a platform that came back `NOT CONNECTED` beside one for the same step that answered, noting that an upload or paste adds it;
- whatever a "— pending [source]" cell awaits, or a "not available" cell could still take from the advisor or a document.

**Is each one really a question?** "I'll use trailing 12 months unless you say otherwise" states a choice. "Is trailing 12 months the right window, or is there a prior brief to measure from?" asks one. The second form is required, in the file first and then again in chat.